`ANTHROPIC_AUTH_TOKEN` ranks second among the places where the Python v2 and TypeScript v1 SDKs for the Claude API look for a credential:

1. `ANTHROPIC_API_KEY`
2. `ANTHROPIC_AUTH_TOKEN`
3. the profile that `ANTHROPIC_PROFILE` names
4. the workload identity federation variables
5. the active profile on disk: the one in the `active_config` file, otherwise `default`

The earliest match is the only one used. A credential passed in code skips this search of the environment and disk altogether.